Partway through an overnight run, a graduate student's model stops reporting a number for its loss and prints NaN ("not a number") instead. He needs to know whether the data or the training is at fault.

The troubleshooting guide of the scvi-tools skill, in Anthropic's Bio-Research plugin (repository anthropics/knowledge-work-plugins), lists three causes of a NaN training loss: numerical instability, bad data, or learning rate issues. It offers three fixes. First, filter out cells with fewer than 200 genes and genes seen in fewer than 3 cells. Second, remove cells whose counts sum to zero. Third, rely on gradient clipping, which the guide says is built into scvi-tools, and train for up to 200 epochs with early stopping. Here `sc` is scanpy and `adata` is the AnnData dataset.

```python
sc.pp.filter_cells(adata, min_genes=200)
sc.pp.filter_genes(adata, min_cells=3)

adata = adata[adata.X.sum(axis=1) > 0].copy()

model.train(max_epochs=200, early_stopping=True)
```